**Q: We wrote our CLAUDE.md files for Claude Code a while back and figured they were done. Do they really need upkeep?**

Yes, because both the codebase and the models change. Two habits help.

First, review CLAUDE.md edits in pull requests like any other documentation change, so the written conventions track the code.

Second, revisit the files after major model releases. An instruction added to work around an older model's limitation may become overhead once a newer model handles that case on its own. A rule that forces single-file refactors is one example: delete it once the limitation is gone.

You can also add a `Stop` hook whose script reviews the session transcript and proposes CLAUDE.md updates.